Haloo, according to its Haloo Trademark Clearance listing in the Claude marketplace, performs "a deep, full clearance search, not a knockout." The listing makes two claims about the foundation of that trademark search: it is built on examiner methodology, and it is trained on real-world trademark outcomes. Both are Haloo's own descriptions of the service that the listing connects to Claude.